Elena is building a Claude agent for patent-landscape research that may run for dozens of searches. So far she has only written "work hard and be thorough" in the prompt, and she wants request settings that say the same thing precisely.

On the Messages API, four request-level parameters tell Claude how hard to work and how to manage its own context: thinking, effort, task budget, and compaction. The Claude Cookbook agentic search harness of June 25, 2026, which tests `claude-sonnet-5-5`, sets the first three this way in Python:

```python
THINKING = {"type": "adaptive"}
OUTPUT_CONFIG = {
    "effort": "max",
    "task_budget": {"type": "tokens", "total": 3_000_000},
}
```

Thinking is adaptive, effort is `max`, and the task has 3,000,000 tokens in total. Task budgets use the `task-budgets-2026-03-13` beta. Compaction, which summarizes long history on the server, is configured separately under the `compact-2026-01-12` beta.